An attack surface analysis, started in Claude Code with the Claude Security plugin's `/claude-security:attack-surface-analysis` command, may take a long time and use a significant number of tokens. Until it ends, leave Claude Code open. For the same period, don't commit, don't switch branches, and don't edit files.